**Q: The Enterprise Search plugin ranks sources by the kind of question asked. Does that mean the low-ranked ones get dropped from my search?**

It does not. The source-management skill in Anthropic's Enterprise Search plugin (anthropics/knowledge-work-plugins) is explicit about the purpose of its rankings: "Use these priorities to weight results, not to skip sources". The skill defines a separate priority order for five query types: decision, status, document, people and factual/policy. Its reasoning is that different query types benefit from searching certain sources first. On a status question, for instance, the wiki ranks fifth, and that position affects its weighting without being grounds for skipping it.